Requests like "contract status" or "send the proposal" are meant for one component of a Claude sales plugin. It sends Docusign and PandaDoc proposals by way of Zapier and tracks them. A Stripe invoice is created after a proposal has been signed, and the rep receives an alert in Slack. In the Zapier for Sales plugin, this component is called proposal-tracking.